To estimate model usage before testing a Claude Code plugin, multiply cases by runs and double the result, because the runs are repeated without the plugin as a baseline. With the default three runs, a single case means six agent runs and five cases mean roughly thirty. Then add three short judge calls per run for each grader of type `llm` or `baseline`. That total approximates the calls `claude plugin eval` makes against your plan usage or API bill.